**Q: Is the conversation frozen once a tool call is marked as running? Building a coding assistant on the Claude Messages API, and users tend to type follow-ups mid-job.**

It isn't frozen. After your application answers a slow call with `status: "running"` (an async tool call), Claude keeps working. In a session with `claude-opus-5-6`, three things remain possible while the job runs:

- Claude can call your other tools, and you answer those calls as usual.
- Claude can tell the user what's happening.
- Claude can reply to the user's next message.

A user can start a test run, ask an unrelated question, and get an answer before the tests finish. Your application still sends the slow tool's result when it's ready.